**Q: I assume the search in Contact Manager for GoHighLevel can use fields we defined ourselves, not just standard ones like name and email. True?**

True. The `find-contacts` skill in Contact Manager for GoHighLevel, MakeBox AI's plugin in the Claude marketplace, searches GoHighLevel contacts by your own fields. It also searches by name, phone, email, tag, city, source, owner and date. Beyond looking up people, the skill builds segments and gives a count for them, so you can see how many contacts match. Its description says to use `find-contacts` when someone asks who or which contacts match something.